One model per guide is the pattern for three of the four entries on the Claude Platform "Migration guides" page: Claude Opus 5.6, Claude Sonnet 5.6 and Claude Haiku 5.5 are each handled individually. The remaining entry is the single exception, because it covers the move from previous Claude versions to either of two models. Those two are Claude Fable 5.2 and Claude Mythos 5.2.